The Ubersuggest plugin for Claude provides data on backlinks, which are links pointing to a site from other sites. Its marketplace listing names backlink and referring-domain data, anchor texts (the clickable words of a link), backlink overview metrics and backlink opportunities from competitors. The plugin's tools include `backlinks`, `backlinks_overview`, `linking_domains`, `anchor_texts` and `backlink_opportunity`.